A bookshop owner's approved plan for an author event lists Instagram posts, a LinkedIn announcement and a newsletter. He wonders what he will actually receive for each one. The canva-creator skill in Anthropic's small-business plugin routes campaign content down one of two paths, depending on the channel.

The Canva (social) path covers Instagram, Facebook, X/Twitter and LinkedIn. Each item on it produces a Canva design, a caption and a scheduled HubSpot post.

The text-only path covers email, whether newsletter, marketing or drip. Each item on it produces a subject, a preheader and a body, surfaced inline for the owner to send from their own tool.

His Instagram and LinkedIn items therefore come back designed and scheduled, while the newsletter arrives as plain text that he sends himself.